**Validation Checks in the audit justification document**

Validation Checks is the part of the Prior Authorization Review skill's audit justification document (anthropics/healthcare repository) that records three checks and where each result came from. Provider verification lists the NPI, the provider's 10-digit identifier, with verification status and provider details, sourced from the NPI MCP Connector. Diagnosis code validation is a table of ICD-10 codes with descriptions, billable status and validation status from the ICD-10 MCP Connector. Procedure code validation tabulates CPT/HCPCS codes, descriptions and validation status from the CMS Physician Fee Schedule.